Priya writes the cleanup job for a media startup. After the job removes an unused key configuration from the Anthropic organization, it currently assumes success whenever nothing crashes. She wants a proper check and a log line naming what was removed.

The response of Delete External Key, the beta organization endpoint `DELETE /v1/organizations/external_keys/{external_key_id}` in the Claude API, gives her both. A successful call returns HTTP 200 with a JSON body like this:

```json
{
  "id": "ekey_01AbCdEfGhIjKlMnOpQrStUv",
  "external_key_id": "ekey_01AbCdEfGhIjKlMnOpQrStUv",
  "type": "external_key_deleted"
}
```

The `type` field is `"external_key_deleted"`, and `external_key_id` holds the ID of the deleted External Key. Priya's job can confirm the 200 status, check `type`, and log `external_key_id`. She should avoid reading `id`, which is deprecated and always has the same value. The job also needs a failure path, since the request is rejected while any workspace still references the config.